**Single sign-on, access control, domain capture and a data agreement for K-12**

Four items accompany a school-wide or district-wide rollout of Claude in US K-12 education: a K-12 data processing agreement, domain capture, role-based access control, and single sign-on. Anthropic lists all four as features of one package, an Enterprise offering that qualifying organizations receive free. Schools and districts looking for that set of features will find it under the name Claude for Teachers, in its Enterprise version for US K-12 schools and districts.